A lab operations manager at a university institute turned off the standalone Claude Science desktop app last month. Today a postdoc mentions that she still uses Claude Science, and he wonders whether the switch ever took effect.

The Compliance API can show the state that is enforced. He calls the effective organization settings endpoint with the organization's UUID:

```http
GET /v1/compliance/organizations/{organization_id}/settings
```

The `settings` list holds Boolean entries for the standalone Claude Science desktop app, and `claude_science_enabled` reports whether that app is on. A false value is narrower than it looks. It says that the standalone app is off, yet members might still be able to use Claude Science in Claude. The postdoc's remark therefore does not contradict a false reading. The endpoint returns the state after all policies are applied, which may differ from what the admin console shows.